Landscape designers at Amara's studio ask Claude about plant species, then switch to a browser to see what each one looks like. Amara, who manages their Claude Desktop on third-party (3P) configuration, wants pictures in the answers themselves.

Image search with Brave does that. In Claude Desktop 20.10192.0 or later, Claude can search the web for images and show them in its answers in the Claude tab, provided the built-in `websearch` server in `managedMcpServers` has `provider` set to `brave`. The feature is off by default. Amara turns it on by setting `mcpAppWidgetsEnabled`, labeled **Interactive content**, to `true`.

That key has a second effect: it also turns on ready-made cards, which records of Claude's responses leave out. Her firewall must allow `imgs.search.brave.com` as well as `api.search.brave.com`. Code sessions don't get image search.